At the end of building an agent on Claude Managed Agents with the `launch-your-agent` Claude Code skill, the founder sees the run log, verdicts, schedule and Console links together in a browser. They appear on an HTML page that the skill wrote earlier and now reopens. The CLAUDE.md file of the anthropics/launch-your-agent repository calls this the "closing interface", and the page that fills the role is the skill's overview page.